**Must I enable tracing on a Claude Managed Agents session to see what it's doing right now, and what are my viewing options?**

A live trace view exists in the Anthropic Console for every session. It streams tool calls and messages in real time at this address:

```
https://platform.claude.com/workspaces/{workspace}/agents/sessions/{session_id}
```

Fill `{workspace}` with the workspace that the API key belongs to. The value `default` is correct only for the organization's Default workspace, and other workspaces need their ID. Printing the URL immediately after creating the session makes it easy to click through.

The second option is the shell, where the `ant` CLI streams events live:

```sh
ant beta:sessions:events stream --session-id "$SID" --format yaml
```